**Shared request template, 400 from the newer Claude models**

Suppose one JSON template feeds several Claude models, and calls to `claude-fable-5-2` and `claude-opus-5-6` both return HTTP 400. A fixed thinking budget in the template produces exactly this result. Fable / Mythos 5, 5.1 and 5.2, Opus 4.7 onward and Sonnet 5 onward no longer have the parameter, so the Messages API refuses it. The fix is to request adaptive thinking with `"thinking": {"type": "adaptive"}` and delete the offending field, which is named `budget_tokens`.